**`subscriptions/listen` and long-lived MCP requests**

`subscriptions/listen` is an example of a long-lived request in the Model Context Protocol (MCP), specification 2026-07-28. Despite its duration, it remains request/response, and its response is an open stream of notifications, which are one-way messages that the receiver does not answer. The state of a long-lived request is scoped to the request itself and not to the connection underneath it. Long-lived requests therefore fit within MCP's stateless design.